Every time the events company where Mei works books a new conference, a Slack channel is opened for it. Mei wants her onboarding script to add that channel to the organization's Claude setup, check the entry and edit it later.

Claude Tag's Slack channel resource in the Anthropic Python SDK covers those steps. It is a beta API at `client.beta.organization.claude_tag.slack_channels`. The method `create(**params)` sends POST /v1/organizations/claude_tag/slack_channels. The method `retrieve(id, **params)` sends GET /v1/organizations/claude_tag/slack_channels/{id}, and `update(id, **params)` sends POST to that {id} path.

```python
def add_channel(client, **params):
    return client.beta.organization.claude_tag.slack_channels.create(**params)

def edit_channel(client, id, **params):
    return client.beta.organization.claude_tag.slack_channels.update(id, **params)
```

All three methods return `BetaClaudeTagSlackChannel`. The identifier argument for `retrieve` and `update` is named simply `id`.